**How configured values reach a Claude Code mod's code**

When a plugin manifest declares `userConfig` fields, their values arrive in the mod's code with defaults already filled in. They come through the `options` argument, passed alongside `on` to the function that the mod's entry point exports:

```js
register(on, options)
```

Claude Code calls that entry point the hooks module. It has to be an ES module, and its filename ends in `.js`, `.mjs`, `.cjs`, or `.jsx` for JavaScript, or `.ts`, `.mts`, `.cts`, or `.tsx` for TypeScript.